**How many requests are left? Reading it off a PHP response**

A worker that paces its own Claude API traffic can look at the requests-remaining and tokens-reset headers of each response without giving up the message itself. In the PHP SDK this takes three moves: make the call through the `->raw` accessor, pull each header with `getHeaderLine()`, and call `parse()` afterward for the usual result.

```php
$response = $client->messages->raw->create([
    'model' => 'claude-opus-5-6',
    'maxTokens' => 1024,
    'messages' => [['role' => 'user', 'content' => 'Hello']],
]);

$remaining = $response->getHeaderLine('anthropic-ratelimit-requests-remaining');
$reset = $response->getHeaderLine('anthropic-ratelimit-tokens-reset');
$message = $response->parse();
```